**How do I approve Claude's desktop actions without writing the whole loop?**

*TypeScript shop. I'd like a hook to say yes or no, and as little plumbing as possible.*

Use the computer toolset in the Claude SDKs. For `computer_toolset_20260801`, the toolset that gives Claude screenshot, mouse, and keyboard control, the Python and TypeScript SDKs include a computer toolset class, currently in beta. The SDK runs the loop and runs the approval callback that you pass in.

Your part is the driver for the environment. You can begin with a partner's driver or write one yourself in Python or TypeScript. Since this is a client toolset, every call still executes in an environment you control. Handling the tool calls yourself through the Messages API remains an option.